**Checking your own monthly credit spend on a Team or Enterprise plan**

An organization-wide spend limit won't be visible to a Team or Enterprise member who checks their usage credits in Claude Code. What they see is personal: this month's own spend, compared with an organization-set limit that applies to them, or standing alone if they have none. To see it, run `/usage` and find the usage-credits row. If that row is absent, usage credits may be off for you, since it isn't shown in that case.